The signature of a thinking block comes last when the Claude API streams that block, after the summary of Claude's reasoning. It matters when the conversation continues. An application that streams thinking summaries and plans another turn should build the final message with the SDK's helper, because doing so keeps the signature in the message.